Two developers share a restaurant-ordering agent. Grace wrote code that appends blocks to the conversation by hand to announce that the delivery-quote tool is available. Her teammate now wants to switch the same tool off with a one-line helper call when the kitchen closes.

In the Anthropic Ruby SDK's beta tool runner (`client.beta.messages.tool_runner`), those are two mechanisms for changing tools mid-conversation: `tool_addition` / `tool_removal` blocks that you append yourself, and the `#add_tools` / `#remove_tools` methods, which send the change as a message for you. For a given tool, use one or the other, not both.

The team picks the methods for the delivery-quote tool, deletes Grace's hand-appended blocks for it, and passes `betas: ["inline-tools-2026-09-15"]`, which the runner doesn't add:

```ruby
runner.each_message do |message|
  runner.add_tools(delivery_quote) if kitchen.just_opened?
  runner.remove_tools(delivery_quote) if kitchen.just_closed?
end
```

`delivery_quote` and `kitchen` are their own objects.